**Do I need to harden the EFS bucket afterwards (versioning, encryption, public access), or does the template handle that?**

The Enterprise Frontier Safeguards (EFS) CloudFormation template sets those, and the bucket configuration must not be edited after deploying. The bucket has versioning enabled, `BucketOwnerEnforced` object ownership and all four public access blocks on. Default encryption is `aws:kms` with a symmetric KMS key that has rotation enabled.

Its lifecycle rules also clean up: noncurrent versions under `slab/`, `media/`, `safeguards-data/slab/` and `safeguards-data/media/` expire after 3 days, incomplete multipart uploads are aborted after 7 days, and the daily inventory reports, written in Parquet format, expire after 14 days.